**Is there a generator for starting a new MCP conformance scenario, or is it all by hand?**

SEP-2484 (created 2026-03-27) specified a scenario scaffolding tool for the Model Context Protocol conformance repository. The command it gave is:

```bash
npx @modelcontextprotocol/conformance new-scenario --sep <number>
```

Replace `<number>` with the number of the SEP that the scenario covers. A scenario is the TypeScript conformance test whose checks exercise a SEP's normative requirements.

When SEP-2484 was written, the tool was planned work: it was to be added to the conformance repository, along with the structured traceability file format, before SEP-2484 itself reached `Final`. SEP-2484 now has Final status and is kept as a historical record, so changes made after finalization are not reflected in it.